**Q: Is the audit in Antwork's Claude plugin just an engagement-numbers report?**

No. The `antwork-audit` skill in the Antwork social-media plugin is meant for a full audit, health check or scorecard of a social-media presence managed through Antwork, and engagement performance is only one of the areas it covers. Its description also names voice consistency, posting cadence and content quality. An audit request therefore takes in how consistent the accounts sound, the rhythm of posting and the quality of the posts, as well as the engagement figures.